An agent that plans wind-farm maintenance campaigns keeps losing track of dependencies late in its long runs. The developer already raised the effort parameter on Claude Opus 5.6, and her evals still miss the target.

That is the point at which Claude Fable 5.2 (`claude-fable-5-2`) fits. It is intended for demanding reasoning and long-horizon agentic work, and for cases where Claude Opus 5.6 at higher effort still falls short on evals.

The move doubles the base price: Claude Fable 5.2 costs $8 per million input tokens and $40 per million output tokens, against $4 and $20 for Claude Opus 5.6. Both are rated Moderate in comparative latency. She switches the model ID to `claude-fable-5-2` and reruns the same evals. Organizations on zero data retention should check the data retention requirements before adopting Claude Fable 5.2.